**Hooks registered by the security-guidance plugin**

The security-guidance plugin for Claude Code is built entirely on hooks, the mechanism for running code at specific points in Claude's loop.

| Hook event | Purpose |
| :- | :- |
| `SessionStart` | Bootstraps the plugin's Python environment |
| `UserPromptSubmit` | Captures the working-tree baseline for the end-of-turn diff |
| `PostToolUse` on `Edit`, `Write`, `NotebookEdit` | Per-edit pattern match |
| `Stop` | End-of-turn diff review, in the background |
| `PostToolUse` on `Bash`, filtered to `git commit` and `git push` | Commit and push review, in the background |